**Programmatic checks: deterministic grading for constrained outputs**

Programmatic checks include exact match, contains-substring, JSON validation against a schema, a classification label from a fixed set, code that compiles and a test that passes. They are deterministic and free. In an eval of a Claude app they fit a constrained output space, such as a number, a label from a closed set, structured data or a pass/fail result, where the check measures the answer and not the phrasing. Free-form prose with many valid phrasings makes them brittle, and a model judge should grade it instead.